**My app answers questions about a JavaScript framework that shipped a big release in August 2026. Which Claude models are likely to cover that period?**

Compare each model's reliable knowledge cutoff, the date through which its knowledge is most extensive and reliable:

| Model | Reliable knowledge cutoff |
| :-- | :-- |
| Claude Opus 5.6 | October 2026 |
| Claude Sonnet 5.6 | October 2026 |
| Claude Fable 5.2 | June 2026 |
| Claude Fable 5.1 | June 2026 |
| Claude Haiku 5.5 | June 2026 |

August 2026 falls inside the range for Claude Opus 5.6 and Claude Sonnet 5.6 and after the cutoff for the other three. Claude Fable 5.1's training data cutoff is also June 2026, so with that model, put the release notes in your prompt.